**Q: What did the Epilepsy Foundation get out of its weekly AI report on Sage chats, and did it improve over time?**

David-Alexandre Jost, the Foundation's Chief Technology and Innovations Officer, used Claude Opus to produce a weekly report on conversations in Sage, the Foundation's public epilepsy assistant. When he spoke with Anthropic, he had been running it for about six weeks and said it got better each time. He credited that partly to his own weekly feedback on which conversations to focus on. The report picked out two kinds of conversation: ones worth sharing with the team because they made a great story, and ones that revealed a problem on the prompt side, where a guardrail needed tightening.